**`supportedCommands()` and mid-session changes (TypeScript Agent SDK)**

`supportedCommands()` returns the commands available in a Claude Agent SDK session, and how fresh the result is depends on the SDK version. On Agent SDK v0.3.216 or later, the method tracks the latest push, so calling it after an `SDKCommandsChangedMessage` (`subtype: "commands_changed"`, sent when the available commands change) returns the same updated list as that message's `commands` array. In earlier versions, it returns the snapshot captured at initialization and never reflects mid-session changes.